`output_config.format` is the Messages API field that requests JSON outputs, the structured outputs feature that sets the format of Claude's response. In a raw call to `POST https://api.anthropic.com/v1/messages`, it takes `type: "json_schema"` and the schema itself. This part of a request body asks for a name and an email address:

```json
"output_config": {
  "format": {
    "type": "json_schema",
    "schema": {
      "type": "object",
      "properties": {
        "name": {"type": "string"},
        "email": {"type": "string"}
      },
      "required": ["name", "email"],
      "additionalProperties": false
    }
  }
}
```

SDK helpers fill in the field automatically and parse the response into the developer's type.